**Q: I saw JAKALA listed among Anthropic's customer stories. Who are they?**

JAKALA is a data and AI company with its headquarters in Milan. It employs more than 3,600 people across 30+ countries, and its clients come from banking, insurance, luxury hospitality, telco, cruise, and education. Anthropic's case study on the company, titled "JAKALA brings production AI agents to enterprise clients across Europe with Claude," classifies it as a large professional-services firm in the EMEA region and lists the Claude Agent SDK as the product it uses. JAKALA builds the production agents it deploys for clients on that SDK.